`message.usage.output_tokens` gives the final output token count of a streamed response in the Claude API Ruby SDK, where `message` is the value returned by `stream.accumulated_message`. Because `accumulated_message` waits for the end of the stream before returning, the usage on that message is the final usage.

```ruby
stream = client.messages.stream(
  model: :"claude-opus-5-6",
  max_tokens: 64000,
  messages: [{ role: "user", content: "Write a haiku" }]
)

message = stream.accumulated_message
puts message.usage.output_tokens
```